A site reliability engineer is writing a runbook entry on tunnel secrets. One line asks where the value comes from when someone requests it from Anthropic, and whether Anthropic holds a saved copy.

For the Claude API's Tunnels API, the answer concerns the Reveal Tunnel Token endpoint, `POST /v1/tunnels/{tunnel_id}/reveal_token`. It returns the tunnel's connector token, the credential used to run the tunnel. The value is fetched live each time the endpoint is called, and Anthropic does not store it. His runbook can say that every reveal is a fresh fetch and is not a read from a copy kept by Anthropic.

He also notes that the Tunnels API is in research preview, requires the `anthropic-beta: mcp-tunnels-2026-06-22` header, and may change without a deprecation period.